HTTP status `404`, when returned by the Admin API's project tag endpoints, covers more than missing projects. A deleted claude.ai project produces it, but so can a project that still exists. Two such cases are projects protected with trusted devices and projects that claude.ai creates for a feature of its own. Reading the status as "this project is gone" is therefore unsafe without further checking. These endpoints, in beta for eligible Claude Enterprise organizations, read and set project tags: labels like `cost_code` set to `CC-4410` that group usage and cost in reports.